While filling in a rollout checklist for Claude Desktop, a systems administrator named Hana reaches a row asking which sessions Anthropic's agreement for health information covers. A colleague assumes that turning on the HIPAA readiness setting settles the question for every provider.

That assumption is wrong for two providers. Anthropic's BAA (Business Associate Agreement) doesn't cover Claude Desktop on Claude Platform on AWS, and it doesn't cover Claude Desktop on Claude Models on Google Cloud (Anthropic managed). The exclusion holds even with HIPAA readiness enabled. PHI (protected health information) must be kept out of sessions that use either provider.

Connectors matter for that row too. In Claude Desktop on 3P, what Claude reads through the Anthropic-hosted remote Microsoft 365 connector becomes part of the conversation, which goes to the inference provider. The hosted server has not been evaluated for HIPAA compliance, and organizations following HIPAA should use the local connector.